A progress dashboard for a rubric-graded task in Claude Managed Agents, a beta feature, typically answers two questions: what is the agent doing, and how is the grading going? Both answers come from the session's event stream. The agent's messages and tool use arrive as `agent.*` events. The count of iteration loops and the feedback process of the grader, the evaluator that the harness provisions automatically for an outcome, arrive as `span.outcome_evaluation_*` events. Those span events appear only when the session is outcome-oriented.